**`enabledPlugins` vs `extraKnownMarketplaces` in Claude Code: what's the difference?**

Both are settings keys that declare what you want, but they cover different things. `enabledPlugins` states which plugins should be turned on. `extraKnownMarketplaces` states which marketplaces should exist, a marketplace being a place you add and then install plugins from. An entry in either key is a declaration and nothing more: Claude Code still has to fetch the marketplace and plugin files to `~/.claude/plugins/`, and the running session still has to load the plugin before you can use it. One limit applies to repositories: an Anthropic-hosted cloud session doesn't add marketplaces that a repository lists under `extraKnownMarketplaces`, since doing so needs a workspace trust dialog that such a session never shows.